**We have CSRF tokens and we print the user's email on the permission screen for our Claude connector. Is there any wrong-account risk left to handle?**

One more check is needed in the signing in with Claude beta. An attacker can trick a browser into logging in to the wrong account, for example through an emailed sign-in link. Showing the email address lets the person spot that, but your server should also confirm that the account on screen is the one that connects.

Include the displayed account's ID in the allow form of the permission screen, where the person grants Claude access. On submission, compare it with the account logged in to that browser's session, and proceed only when they match. If they differ, show your login page or render the permission screen again for the account that is logged in.